Agents named in `predefined_agents` must agree on inference geo with the agent that lists them. In Claude Managed Agents (beta), the `multiagent` configuration lets an agent hand work to others, and its `subagents` and `workflows` settings each contain such a list. Either the agent and all listed agents pin the same `inference_geo`, or none of them has a pin. Java and PHP spell the list `predefinedAgents`, and C# and Go spell it `PredefinedAgents`.